**Is the price jump to Claude Fable 5.2 bigger from the older Opus?**

*Finance thinks our Claude Opus 4.8 workloads will see a different per-token change than the Claude Opus 5 ones. True?*

No, the starting rates match. Claude Opus 4.8 and Claude Opus 5 each cost $5 USD per million input tokens and $25 USD per million output tokens, and prompt cache reads on those two models are $0.50 USD per million tokens. Claude Fable 5.2 charges $8 USD for input, $40 USD for output and $0.20 USD for cache reads, all per million tokens. From either Claude Opus model, input and output rates rise while cache reads get cheaper. Cache read prices differ by model, so label each figure with the model it belongs to.